**Creating, listing and removing managed rooms in Zoom**

To add a managed Cisco/Polycom room through Zoom's API, an app needs `crc:write:room:admin` or `crc:write:room:master`. Retrieving one room takes `crc:read:room`, seeing all of them takes `crc:read:list_rooms`, editing takes `crc:update:room`, and deleting takes `crc:delete:room`, again with `:admin` or `:master` appended. The Zoom plugin in Anthropic's knowledge-work-plugins repository records these in the Cisco/Polycom Rooms table of its Conference Room Connector (CRC) granular scopes.